The Individual Contributor License Agreement v2.2 for the Anthropic SDK for Rust includes a warranty disclaimer in section 6. Contributions, the original works a contributor intentionally submits to Anthropic, PBC, are provided on an "AS IS" basis, without warranties or conditions of any kind, either express or implied. The section names title, non-infringement, merchantability and fitness for a particular purpose, and says the list is without limitation. The disclaimer holds unless applicable law requires otherwise or something else is agreed to in writing.